A turn in a Claude Managed Agents (beta) session can outlast the connection that a Rust client is using to watch it. The server-sent events (SSE) stream may close mid-turn, or reading from it may fail mid-turn. A client that equates either outcome with completion stops listening while work remains. Both outcomes show up at the same place in the code, the call that fetches the next event, so that is where the client needs a path for reopening the stream: `stream.try_next()`.

```rust
let next = stream.try_next().await; // an error or no event: the turn may not be over
```